Finding out which tools a Model Context Protocol (MCP) server offers and running a particular one are the two core jobs of a custom MCP client class, the wrapper a developer writes around the MCP Python SDK's connection to the server. The Claude Academy course "Introduction to Model Context Protocol" gives each job its own function. Fetching every available tool is done by `list_tools()`, while executing a specific tool on the server is done by `call_tool()`.